**Self-hosted Agent Proxy outages (Claude Code)**

An outage of the self-hosted Agent Proxy affects every Claude Code self-hosted runner that registers through it. While the proxy is down, such a runner can't start, and its API calls fail. A longer outage does more damage: if the proxy stays down longer than the runner's lease, the runner can be removed and then exits, interrupting the sessions on it. Any session that resumes on another runner loses the work it had not pushed.